**Decision guide: which update type answers the question?**

When an organization's settings change, the Claude Compliance API feed (`GET /v1/compliance/activities`) reports it in a `ClaudeOrganizationSettingsUpdated` activity. The activity's `updates` array labels each change with a `type`, so answering a question starts with choosing the right label.

| Question about the organization | `type` to match |
|---|---|
| Did the chat setting change? | `chat_enabled` |
| Did the Claude Design setting change? | `claude_ai_design_enabled` |
| Was the standalone Claude Science desktop app turned on or off? | `claude_science_enabled` |
| Did the Claude Code quick web setup setting change? | `claude_code_quick_web_setup_enabled` |
| Did the per-member self-serve data export setting change? | `allow_member_data_export` |
| Was Claude's lookup of one-time sign-in codes allowed or disallowed? | `browser_sign_in_code_lookup_enabled` |

All six share one shape: `current_value` and `previous_value` are each a boolean or null, so the same parsing logic serves them all.

The names follow no single pattern, which makes exact matching important. Claude Design appears with the prefix `claude_ai_`, while chat is simply `chat_enabled`. Member data export begins with `allow_` and has no `_enabled` suffix, so a filter that selects only names ending in `_enabled` would skip `allow_member_data_export`.

Scope matters as well. The `claude_science_enabled` entry refers to the standalone desktop app for the organization. The sign-in code entry covers the setting that lets members have Claude find one-time sign-in codes in its browsers and offer those codes for approval.